Checking the cap of every person in a Claude Enterprise organization is unnecessary when the goal is to catch those about to be blocked. Narrow the field first by month-to-date spend, keeping the heaviest spenders or all members over a dollar figure you choose, and then look up caps for that group in batches. Anyone flagged can receive a message, an approval of their pending increase request where one exists, or a higher cap via `POST /v1/organizations/spend_limits`. The spend figures come from the Usage and Cost Analytics API cost endpoint, and the caps come from `GET /v1/organizations/spend_limits/effective`.